Sharing is the signal. When an application on `anthropic` Python SDK 1.x uses one client, transport or exception type both for the SDK and for its other `httpx` code, a process-wide redirect from `httpx` to the fork `httpx2` is preferred over editing imports. The same holds when the application depends on APM, tracing or mocking tools that patch `httpx`. The redirect is `httpx2.alias_httpx()`. A library is the exception: it changes its own imports and leaves that call off its import path, so it is not imposed on the library's users.